Priyanka is building her own AI agent for a logistics company. Her first design stuffs every procedure into the agent's context at launch, and she wants a scheme that brings in detail only as it becomes useful.

Agent Skills use a loading method called progressive disclosure, which reveals a skill to the agent in three stages. A skill is a folder containing a `SKILL.md` file of metadata and instructions.

1. **Discovery**: at startup, the agent loads only each skill's name and description.
2. **Activation**: when a task matches a skill's description, the agent reads the full `SKILL.md` instructions into context.
3. **Execution**: the agent follows those instructions, optionally running bundled code or loading referenced files as needed.

Priyanka splits her procedures into separate skills and has her agent follow these three stages in place of loading everything up front.